**Validating an external key from Go**

An organization's external key has a dedicated validation endpoint: a POST to the key's path followed by `/validate`, written in full as /v1/organizations/external_keys/{external_key_id}/validate. A Go caller using the Anthropic Go SDK passes only the context and the key's ID, so there is no params struct to build. What comes back is an `*anthropic.BetaOrganizationExternalKeyValidateResponse`, a different type from `*anthropic.BetaExternalKey`. The beta method that makes this request is `client.Beta.Organization.ExternalKeys.Validate`.

```go
resp, err := client.Beta.Organization.ExternalKeys.Validate(ctx, externalKeyID)
if err != nil {
	return err
}
```